A startup founder hosting an investor update wants a custom question panel beside the embedded Zoom webinar, where the audience posts questions and her team replies in place.

The Web SDK supports this through a Q&A client, as shown in the Zoom plugin's Meeting SDK webinars reference in Anthropic's knowledge-work-plugins repository. `client.getQAClient()` provides `isQAEnabled()`, `askQuestion()` (a second argument of `false` makes the question public), `getAllQuestions()`, and `answerQuestion()`, which only panelists and hosts may use. The `question-created` and `answer-created` events let the panel update as items arrive.

```javascript
const qaClient = client.getQAClient();
const isQAEnabled = qaClient.isQAEnabled();

await qaClient.askQuestion('What is the pricing?', false);  // false = public
await qaClient.answerQuestion(questionId, 'The pricing is...');  // panelist/host only
const questions = qaClient.getAllQuestions();

client.on('question-created', (payload) => {
  console.log('New question:', payload.question.text);
});
client.on('answer-created', (payload) => {
  console.log('Answer:', payload.answer.text);
});
```